Anthropic's article of October 6, 2026, "How Comcast and Booz Allen use Claude Mythos to find exploit chains and secure their codebases," closes with a look at what comes next. Anthropic said there that, as models with the capabilities of Claude Mythos become part of everyday security work, organizations can examine their own systems the way a skilled attacker would. The company described this as tracing how code, configuration, and legacy components interact, and then closing the gaps between those parts before anyone else finds a way through them.